Luis maintains an agent that looks up recipes in a document collection. Whenever it asks for a filename that does not exist, his Python script crashes with a traceback and the run is lost.

The tool executor in the Claude Cookbook's context engineering example (March 20, 2026) for the Claude API offers a different pattern. The function `execute_research_tool` dispatches on the tool name and returns errors as result strings rather than raising exceptions:

```python
if name == "read_file":
    path = tool_input.get("path", "")
    content = CORPUS.get(path)
    if content is None:
        return f"Error: '{path}' not found. Available: {', '.join(CORPUS.keys())}"
    return content
```

`CORPUS` is a dict that maps paths to documents, so the missing-file message lists the valid paths. An empty `search_files` query returns "Error: query is required." A name that matches no branch falls through to `f"Error: unknown tool '{name}'"`. Luis can give his own executor the same three kinds of return value.